**The Clips reference in the Zoom plugin for Claude**

The partner-built Zoom plugin for Claude, published in the anthropics/knowledge-work-plugins GitHub repository, helps with planning, building and debugging Zoom integrations. Its rest-api skill includes a reference file named `clips.md`, which is an endpoint inventory for the Zoom Clips API. An inventory of this kind lists each operation with its HTTP method, path, summary and operation ID.

The file mirrors the official Zoom API Hub OpenAPI document for the Clips product area, and its methods and paths are generated from that document's `paths` object. It names the canonical OpenAPI JSON as https://developers.zoom.us/api-hub/clips/methods/endpoints.json and gives the base URL as `https://api.zoom.us/`.

In total, the inventory covers 13 endpoint operations. They are spread over 11 path templates, a path template being a path such as `/clips/{clipId}` that may contain placeholders. The operations are grouped under 7 tags: Clips and Upload have 3 operations each, Comment and Transfer have 2 each, and Collaborator, Download and Single have 1 each.

The rest-api skill divides work between two places. `clips.md` is meant for endpoint discovery and inventory, so it answers which operations exist and what their paths are. The skill's `examples/` folder holds orchestration patterns, and it is not the canonical source of path names.